**Q: I've been clicking around Zoom Marketplace looking for the setting that says whether my Android user is a host or an attendee, and I can't find it. Isn't it listed with the app credentials?**

The Zoom plugin's Android Meeting SDK reference, in Anthropic's knowledge-work-plugins repository, doesn't place it there. The variable is `ZOOM_ROLE`, and the reference says its value comes from your app's business logic. It is required, and it sets the signature role: `0` means attendee and `1` means host. The values the reference does locate under Zoom Marketplace -> Meeting SDK app -> App Credentials are `ZOOM_SDK_KEY` and `ZOOM_SDK_SECRET`. Starting a meeting as host also calls for `ZOOM_ZAK`, the host authorization token.